# Self-check: four exercises on streaming with the Claude API Rust SDK

Try each exercise before reading its answer. All of them refer to this code, where `client` and `params` already exist.

```rust
use std::io::Write;

let params = params.max_tokens(64000);
let mut stream = client.messages().create_stream(params).accumulate().await?;
while let Some(event) = stream.try_next().await? {
    if let Some(text) = event.text_delta() {
        print!("{text}");
        std::io::stdout().flush()?;
    }
}
```

**Exercise 1.** Which line sets the output limit, and could this request use `create()` under the default timeout?

*Answer:* `let params = params.max_tokens(64000);` sets it. The value 64,000 exceeds 21,333, and above that threshold the non-streaming `create()` fails before sending when the timeout is the default. The request calls for `create_stream()`.

**Exercise 2.** Why is `event.text_delta()` wrapped in `if let Some(text)`?

*Answer:* The method returns an `Option`. When the event is a text delta, meaning a fragment of generated text, the `Option` holds that text and the pattern binds it to `text`. Otherwise the block is skipped.

**Exercise 3.** Which three pieces make the text visible while it arrives?

*Answer:* They are the `use std::io::Write;` import, the `print!("{text}")` call and the `std::io::stdout().flush()?` call that follows it. The last two run once for every text delta.

**Exercise 4.** The API reports an error after several fragments have been printed. What represents it, and what method does it offer?

*Answer:* An API error in the middle of a stream is `anthropic::StreamError::Event`, and it has `kind()`. The SDK leaves the stream unretried, because it doesn't retry a stream that has already started.